A whole room of learners may share one API key in Anthropic's "Ship Your First Managed Agent" workshop, so each person's cloud resources need a way to stay apart from everyone else's. The workshop's AGENTS.md handles this with a creation rule for the coding agent. Every `name=` argument gets its value from `state.name(...)`, every `metadata=` argument gets `state.owner()`, and no Claude Managed Agents resource is created by any path other than `state.sync(...)`.